**Sending isolation headers from a Node server for Zoom web features**

Virtual backgrounds and other advanced Zoom Meeting SDK Web features need SharedArrayBuffer, JavaScript's shared-memory API, and that API needs two response headers that make the page cross-origin isolated. The opener policy must be `same-origin`, and the embedder policy in this setup is `require-corp`:

```javascript
app.use((req, res, next) => {
  res.setHeader('Cross-Origin-Opener-Policy', 'same-origin');
  res.setHeader('Cross-Origin-Embedder-Policy', 'require-corp');
  next();
});
```

This snippet is the Express.js middleware given in the Zoom plugin's SharedArrayBuffer guide.